After a few weeks, a product counsel finds the launch memos flag things his company has always shipped. The product-legal plugin in Anthropic's claude-for-legal repository offers three ways to change its configuration. For a quick change, he edits the plain-text file at `~/.claude/plugins/config/claude-for-legal/product-legal/CLAUDE.md`. For a full re-interview, or to re-check which tools are connected, he runs one of these:

```
/product-legal:cold-start-interview --redo
/product-legal:cold-start-interview --check-integrations
```

According to the cold-start-interview skill, the settings people tune most often are the risk calibration tables (what blocks versus what ships), the review framework categories and the escalation matrix. It says that when a review feels too cautious, too loose or wrongly framed, the fix is usually in the configuration. His over-cautious memos point him to the calibration tables first.